**Annotated listing: one Claude Tag JWT credential for many regional hosts**

A reporting service answers on `us.reports.example.com`, `eu.reports.example.com`, and `reports.example.com`. The Python SDK call below adds one credential for all three to a Bundle. It uses the Claude Tag API, which is in beta for Claude Enterprise organizations only.

```python
from pathlib import Path
import anthropic

client = anthropic.Anthropic()

credential = client.beta.organization.claude_tag.bundles.credentials.create(
    "capp_011CZkZjLP1cWxj5EtMmdgbq",
    display_name="Regional reports",
    allowed_hosts=["*.reports.example.com", "reports.example.com"],
    auth={
        "type": "oauth2_jwt_bearer",
        "private_key": Path("private-key.pem").read_text(),
        "token_endpoint": "https://login.example.com/oauth2/token",
        "issuer": "crm-client",
        "audience": "https://login.example.com",
        "jwt_lifetime_seconds": 600,
    },
)

print(credential.id)
```

**The positional argument** is the ID of the Bundle that receives the credential.

**`allowed_hosts`** has two entries for a reason. The `*.` form covers every host beneath the name, however many levels down, yet it skips the name itself. The second entry has no wildcard and matches that single host.

**`private_key`** is read from a file as text. The file must hold an RSA private key, PEM-formatted and unencrypted. The field is secret, so responses omit it.

**`token_endpoint`** is where the signed JSON Web Token (JWT) is exchanged for an access token. The URL must be HTTPS and free of an IP address, username, query, and fragment.

**`issuer` and `audience`** fill the `iss` and `aud` claims. Together with the key and the endpoint, they make up the four required fields beside `type`.

**`jwt_lifetime_seconds`** is optional. Here the JWT is valid for 600 seconds; dropping the line gives the default of 300. The other optional fields, unused in this listing, are `subject` for the `sub` claim and `scope` for the `scope` claim.